**Inviting a new hire straight into group-based access**

*We manage permissions through groups on Claude Enterprise. Do I have to invite people as a User and change their role once they've joined?*

No. "Custom" is available as a role when you send the invitation. Three kinds of admin can select it: Owners, Primary Owners, and anyone holding a custom role with the User Management permission set to "Can manage."

After the new member joins, their group memberships determine their access. The Custom role carries no default capabilities or permissions, so make sure the person ends up in a group that has a custom role assigned. A Custom member with no group, or whose groups have no custom roles, can't access any products.